**`workflow_run_id` and `workflow_run.*` events on the session-level stream**

`workflow_run_id` accompanies `session.thread_created` when the new thread belongs to a workflow run, the server's execution of a program written by the primary agent in Claude Managed Agents (beta). The primary stream then receives that thread's `session.thread_status_running`, `session.thread_status_idle` and `session.thread_status_terminated` events, along with the `workflow_run.*` run events. Tool calls from the run thread that need your client are cross-posted there, as with any child thread. The exception is the thread's prompt, an `agent.thread_message_received` event that remains on the run thread's own stream.